**Q: My onboarding script calls `client.beta.user_profiles.create` in the Python SDK for every company we move onto EFS. Is that right even when the company already has a `uprof_` ID?**

Not for those companies. When you onboard an end customer to Enterprise Frontier Safeguards (EFS, in beta) on Claude Models on Google Cloud (Google managed) and they already have a user profile, you mark that existing profile as eligible instead of creating another. A user profile is the per-customer record whose ID you send on each request you make for them.

Add a branch to the script: create and mark a profile for a new end customer, and only mark the profile for an existing one. Before sending requests, retrieve the profile and confirm that `programs.efs.status` is `active`.